**HTTP 403 when retrieving a Claude Tag Bundle credential**

Status 403 alone does not distinguish the endpoint-specific errors you can get when fetching a Claude Tag Bundle credential, because all four of them share it. The value at `error.details.error_code` in the body tells them apart: `organization_level_scoped_api_key_required`, `compliance_configuration_restricted`, `claude_tag_writes_not_enabled` or `api_key_scope_missing`. These are the codes listed for the Claude API's beta Get Bundle Credential endpoint, in addition to the general HTTP errors any method can return.